A vice president at a private equity firm has diligence reports, a financial model and a term sheet for a deal, and needs one document that the committee approving investments can read and vote on. The ic-memo skill in Anthropic's `anthropics/financial-services` GitHub repository is written for this job. It belongs to the valuation-reviewer agent plugin and drafts a structured investment committee (IC) memo for private equity deal approval, combining due diligence findings, financial analysis and deal terms into a professional IC-ready document.

The vice president still has to review the result. According to the repository's README, its agents draft analyst work product for review by a qualified professional, every output is staged for human sign-off, and nothing in the repository constitutes investment advice.